Suppose a 20-page document goes into a prompt along with a question. A detail on page 1 or page 20 has a better chance of being found than a detail on page 11, which a large language model is more likely to miss. The difference comes from position: material in the middle of a long context is the most easily lost. This is an example of context degradation, where more context makes answers worse, and it is worth considering before pasting a full document into a prompt for Claude.